A frozen system prompt, one whose text stays identical across requests, is the first of three design concerns for Claude API prompt caching. The second is deterministic tool order, where tools are listed in the same sequence every time. The third is deliberate placement of volatile content, the parts that change between calls. All three follow from exact prefix matching, since any changed byte invalidates whatever follows it in the request.